A partner at a small U.S. accounting firm looks after the books of many clients. Her staff repeat the same routine chores for each one, and the firm has its own way of doing things that she wants followed. She also wants an accountant to sign off before anything changes.

The Intuit Accountant Suite plugin for Claude was built for this work by Anthropic in partnership with Intuit. It lets accountants manage all of their clients' books in one place and apply their firm's own standards of practice. Claude can help with routine work such as categorizing transactions and reconciling statements, and accountants approve changes before they are saved. The plugin launched on December 8, 2026, in beta and in the U.S., so the partner would be adopting a beta product.